**What exactly is a "task" in MCP? I keep seeing the word and I'm not sure if it's just a request ID.**

It is more than an ID. In the Model Context Protocol (MCP) Tasks extension, a task is a durable state machine attached to a request. It records the execution state of that request so that the client can poll it and collect the result later instead of waiting on the original call. The server generates a task ID that uniquely identifies each one, and only certain requests can be augmented this way.

This definition comes from SEP-2663, created 2026-04-27. That proposal has Final status and is kept as a historical record of the accepted design, so check the current MCP specification for the authoritative requirements before you implement.